The International Rescue Committee's Claude pilot produced two individual accounts of faster work. One program user prepared analysis and slides for senior management in under 30 minutes, a task that previously took a full day. A senior program coordinator said that portfolio-level synthesis, which once required more than a month of manual Excel work, became immediately available.